**Which builder method swaps out the `anthropic-version` header?**

*Beginner here. I have a Java interceptor (code that sees each request before it goes out), and I want it to send a version string of my choosing. I see both `putHeader` and `replaceHeaders` and can't tell which to pick.*

Pick `replaceHeaders` if you are on the Claude API Java SDK release for API version `2026-10-21`:

```java
request.toBuilder()
    .replaceHeaders("anthropic-version", version)
    .build();
```

In that release the client has already added its default `anthropic-version` header by the time your interceptor is called. `putHeader` would add your value as a second one next to the default, which isn't an override. Older v2 code used `putHeader` for this job because the backend added the default header only after interceptors had run.